A manufacturing IT analyst learns that the morning report holds back failure records that lack a safety marking. He then looks at the plant's machine stoppage export, finds no such column anywhere, and worries that every row will be held back.

The `daily-production-report` skill in Anthropic's Claude for Manufacturing plugin separates the two kinds of row. The `safety_flagged` check applies to records whose `source_system` is `breakdown_diagnosis`, which follow a contract; on those, a missing flag blocks the record. Rows from the MES or historian export are not contract records, and the skill tells Claude to leave them exactly as they are. They never carry the `safety_flagged` field, so its absence there means nothing. The skill gives a practical reason too: blocking them would empty the report. The analyst has no column to add to his export.